**Stop one project from sharing notes**

*Claude Desktop on 3P. One project keeps picking up my general notes. How do I separate just that one?*

You can do it yourself from the project. In Claude Desktop on third-party (3P):

1. Open the project's page.
2. Click the **Memory** row.
3. Turn off **Use account memory**.

The setting matters because of a default in version 20.10192.0 or later: a project shares memory with your chats and tasks outside it, scheduled tasks included. Claude can read your memory while it works in the project and the project's memory while it works elsewhere, without changing the notes in either direction. Turning off **Use account memory** keeps that one project's memory separate. An administrator has a different control, `disabledBuiltinTools`, for doing this for everyone.